An automation account that used to be a developer now shows as an admin, and the site reliability engineer on call wants to see exactly what changed.

The Claude API's compliance activity feed (`GET /v1/compliance/activities`) logs a `platform_service_account_updated` activity when a service account is updated. Its optional `updates` array lists the changes. In each entry, `type` names the changed field (`description`, `organization_role` or `unspecified`), `previous_value` holds the old value, and `current_value` holds the new one.

```json
{
  "type": "platform_service_account_updated",
  "service_account_id": "svac_...",
  "updates": [
    {
      "type": "organization_role",
      "previous_value": "developer",
      "current_value": "admin"
    }
  ]
}
```

Because `updates` is optional, she may also meet records that carry no such array.